While a grocery price-comparison agent searches store after store, shoppers used to see lines like "now trying the discount chain" in a side panel. The panel went blank when the agent moved from Claude Opus 5 to Claude Fable 5.2.

The narration changed location. Claude Opus 5 returns text written between tool calls as `text` blocks. Claude Fable 5.2 returns it as progress-update `thinking` blocks, at most one before each tool call. The `thinking.display` setting decides what the app receives:

- `"updates"`, which is in beta, delivers the progress updates as text and keeps reasoning hidden.
- `"summarized"` delivers both.

After choosing a value, the developer changes the panel to render the non-empty `thinking` blocks that sit between `tool_use` blocks. For shoppers who only need status lines, `"updates"` matches the old panel.